Claude Fable 5 and Claude Fable 5.1 share one gap in async tools coverage, which is Microsoft Foundry (hosted on Azure). Every other platform with the feature lists both models: the Claude API, the two Claude Models on Google Cloud offerings, Microsoft Foundry (hosted on Anthropic), Amazon Bedrock, Amazon Bedrock (bedrock-runtime), and Claude Platform on AWS. Async tools let a Messages API application answer a slow tool call immediately and deliver the outcome later. On bedrock-runtime they require InvokeModel, don't work through Converse, and are unavailable in AWS GovCloud.